**`MessageBatchResult::Errored` and its error kind (Anthropic Rust SDK)**

`MessageBatchResult::Errored(result)` is the variant that marks a request in Claude's Message Batches API as having failed with an error. The error is in `result.error`. Getting its kind takes two steps: pass a reference to `anthropic::ErrorEvent::from`, then call `.kind()` on the value that comes back. The `{:?}` format prints it.

```rust
MessageBatchResult::Errored(result) => {
    let event = anthropic::ErrorEvent::from(&result.error);
    eprintln!("{:?}", event.kind());
}
```